`sent_by` is an object on the `user.message` event in the example response of the beta Send Events endpoint for Claude Managed Agents sessions on Amazon Bedrock. In that example it identifies an AWS IAM role through three fields: `type`, set to `role_actor`, an `arn`, and a `role_id`.

```json
"sent_by": {
  "arn": "arn:aws:iam::111122223333:role/ExampleRole",
  "role_id": "AROAEXAMPLEID",
  "type": "role_actor"
}
```